A populated `deleted_at` on a chat returned to a Compliance API export (Claude Enterprise) signals that a user deleted the chat in claude.ai. The export should record it as deleted rather than updated, because no content is left to fetch. Deleting the chat also deleted its message content, attached files, tool-generated files and artifacts. Certain content is an exception and remains after a delete, as described under "Content that remains after a delete."